`gaps` is a skill in the Regulatory Counsel plugin (`regulatory-legal`), part of Anthropic's claude-for-legal GitHub repository, and it is invoked as `/gaps`. Its description calls it an "Open gaps tracker — what's flagged and not yet closed." The plugin watches regulatory feeds, compares new regulations with an organization's policy library, and surfaces the gaps it finds. The `gaps` skill shows which of those flagged items remain open.

```
/gaps
```